An IT manager set a one-hour cutoff on a Linux host that analysts reach through Claude Desktop SSH remote sessions. One analyst left an office workstation awake all night with the app connected, and Claude Code on the host never stopped. Another analyst's session survived a day in which her laptop slept and woke repeatedly.

Both cases match how the unattended time limit works. It measures time with no connection from Claude Desktop, not time with no person present. The count doesn't run while Claude Desktop is connected, even with no one at the device. Each reconnection, such as when the device wakes, starts the count over, so short disconnects don't add up.

The limit, `unattendedLimitMinutes` in `/etc/claude-desktop-ssh/settings.json`, is reached only after one unbroken stretch with no connection. It is for Linux hosts and needs Claude Desktop 6.6395.0 or later on each device.